**Package registries as security scanners for MCP servers**

npm, PyPI, Docker Hub and other package registries perform their own security scanning and vulnerability detection on what they host. They sit underneath the MCP Registry, the official metadata repository for publicly accessible Model Context Protocol (MCP) servers, which is in preview. Because the package registries hold the code and binaries while the MCP Registry holds only metadata pointing to those packages, the MCP Registry delegates scanning to them. Downstream aggregators are the other party to which it delegates that work.